**How long it takes to link a work app to Claude**

Just a few seconds is the configuration time that Anthropic gave, in an article from October 31, 2025, for bringing an outside tool into Claude's working context. The figure applies to each of the Claude Connectors, the ready-made integrations for apps like Stripe, Figma and Hubspot that run on the Model Context Protocol (MCP), an open standard for connecting LLMs with external systems.